During a migration from Claude Opus 5.5 to Claude Opus 5.6, `speed: "fast"` requests to the old model and the new model add up against a single allowance on the Claude API. This holds on platforms where both models have fast mode. Capacity planning there should use the combined traffic, because the two models share one fast mode rate limit.